# Design note: Claude Desktop, gateways and Claude Code 2.1.332

This note is for administrators who support Claude Desktop and its Code tab, where Claude Code sessions run in the desktop app. It records what version 2.1.332 (November 25, 2026) changed.

**Model ids in a user's own settings.** When the Code tab runs on Anthropic's API and a user's own settings contain a gateway address, the release made the tab ignore certain model ids set beside that address. Four kinds are affected: default, side-request, alias and subagent model ids. An id is ignored if it does not start with `claude`. Custom names of any other form therefore have no effect in that situation.

**Auto-compact window.** Under the same conditions (Code tab, Anthropic's API, the user's own settings, a gateway address alongside), a `CLAUDE_CODE_AUTO_COMPACT_WINDOW` value under 200K was also made to be ignored. Direct users to the `/autocompact` command instead.

**Built-in model list.** The Claude apps gateway ships with a built-in list of models. In this release Sonnet 5.5 took the place of Sonnet 4.5 as the second model on that list. Where a policy allows no Opus 4.6, Claude Desktop starts on Sonnet 5.5.

**Telemetry name.** Code tab sessions began reporting `claude-code-desktop` as their default OpenTelemetry `service.name`. There are two ways to handle it:

| Goal | Action |
|---|---|
| Adopt the new name | Update filters keyed on `claude-code` |
| Keep the old name | Set `OTEL_SERVICE_NAME` to `claude-code` |